The survey module of "How people check Claude's work", the September 2026 Anthropic Education Report, recorded how experienced its Claude Academy respondents were (n=95). Daily use was reported by 63 of 95 respondents, and 62 of 95 reported six or more months of experience with AI tools. The data is self-reported. This level of use is well above the general population, and the report makes no prevalence claims beyond its sample.